Before a holiday, event planner Oren has a list of chores: set an out-of-office reply, move a vendor call, update a planning file, tell his team, and email a client a PDF contract.

His admin has enabled write tools for Claude's Microsoft 365 connector, so with his work or school account Claude can:

- Draft, send and organize email, including categories, inbox rules and automatic replies.
- Create, update and delete calendar events, and send invitations.
- Create and update files in OneDrive and SharePoint.
- Send a Teams chat message, post or reply in a channel, or start a new chat.

The contract is the exception. Attachments aren't currently supported in write tools, so Claude can't send, forward or draft emails with attachments. Write tools are also subject to per-user limits.